A marketing agency switched off Claude Tag for the summer, and its operations lead, Helen, assumes the old sessions will simply wait until the team returns. Before relying on that, she can check the Claude Compliance API.

The response of `GET /v1/compliance/organizations/{organization_id}/settings` includes the integer setting `claude_in_slack_session_retention_days`. It gives the number of days without activity after which Claude Tag sessions can be deleted, and that holds even while Claude Tag is off. In the admin settings it appears as "Retention policy" for Claude Tag.

Two details shape how Helen reads the number. Some sessions are kept longer than the stated period, so it is not an exact deletion date for every session. A null value means the retention setting itself is off.